The `build-zoom-video-sdk-app` skill, part of the partner-built Zoom plugin for Claude in the anthropics/knowledge-work-plugins repository, describes the Zoom Video SDK as event-driven. By this it means that an application must listen for the events the SDK emits and render videos in response to them. The skill lists `peer-video-state-change`, `user-added` and `user-removed` as required events, and its examples register each one with `client.on(...)` on the client object created by `ZoomVideo.createClient()`.